Mount failures surface in the worker's log and nowhere in the session's events. When a self-hosted Claude Managed Agents (beta) worker claims a session and cannot mount one of its memory stores, it logs the failure and fails the work item, the queue entry that it claimed. The session emits no error event and stays idle, so the worker log is the place to read the cause.